**Q: How far back does Opus support for service tiers go? We still run Claude Opus 4.5 and I figured it was too old.**

Claude Opus 4.5 is included. On the Claude API, four Opus models support service tiers through the Messages API:

| Model | ID |
| --- | --- |
| Claude Opus 4.8 | `claude-opus-4-8` |
| Claude Opus 4.7 | `claude-opus-4-7` |
| Claude Opus 4.6 | `claude-opus-4-6` |
| Claude Opus 4.5 | `claude-opus-4-5-20251101` |

Service tiers decide whether a request gets Priority Tier's prioritized handling or standard tier's best-effort availability. Model support alone doesn't grant priority: you need an existing Priority Tier commitment, and each commitment names a specific model version. The feature is legacy, and Anthropic no longer sells commitments.